`max_tokens` has a threshold that matters when raising it for Claude Sonnet 5.6: if the new limit is greater than 21,333, the SDK requires the response to be streamed. Migrations can reach this point because code that ran without thinking adds room for thinking tokens, about 16,000 at `low` effort for coding, agents, and documents. A limit of 20,000 stays below the threshold.